**Worked Example: Reading the LG CNS Migration Results**

LG CNS used Claude Code to migrate a Korean construction company's legacy project management system. The reported API figure can be checked directly: 2,888 converted APIs divided by 2,913 total APIs gives 0.991, the 99.1% API mapping completion rate, and the difference is 25 APIs. On the frontend, 1,340 screens went from MiPlatform, a proprietary legacy UI platform, to React, spread over a main portal and a partner portal. The two conversions were not sequential: backend and frontend ran simultaneously on 24/7 parallel tracks.

The way LG CNS organizes such work has three parts.

**People.** A typical project uses pods of five to seven, with a Solution Owner, Architect, Engineers and DevOps. Senior engineers set direction. They define the tasks a large-scale project needs, decompose them along the right boundaries, and establish the sequence and chaining strategy.

**Process.** Planning comes first, with the team giving Claude the objective and intent and asking for a proposed approach. Small, clearly scoped tasks are then defined in YAML, and each stage's output is saved as local files for the next stage.

**Model.** Claude Opus 4.6 was the model the team relied on for core work: architecture design, legacy analysis, complex code generation and multi-step workflow execution. Describing LG CNS's comparison of models, Build Center head Hyosup Bae said Claude often picked up on unstated intent. In architecture design for large projects, he said, it behaved "less like a code generator and more like a consultant that could understand the problem and propose a direction for solving it."